# Review Checklist for an Android Zoom Video SDK Join

This checklist compares an Android app's session join code with the pattern in the Video SDK skill of the Zoom plugin, a partner-built Claude plugin in the anthropics/knowledge-work-plugins GitHub repository.

**1. Confirm that initialization is verified and that the listener follows it.** In the plugin's example, the result of `initialize` is tested before anything else touches the SDK. The session listener is registered once that test passes and before `videoSdk.joinSession(...)` is called.

```kotlin
val initResult = videoSdk.initialize(initParams)
check(initResult.isSuccess) { "SDK init failed" }

videoSdk.addListener(sessionListener)
```

**2. Confirm that the join result is verified too.** The example does not continue past the join without looking at its outcome. A second call to Kotlin's `check` tests `joinResult.isSuccess` and uses the message `"Join failed"`, which distinguishes it from the `"SDK init failed"` message of the earlier test.

**3. Look at where local media starts.** Local media here means the video and audio that the app itself starts. The plugin's note reads "Start local media after join success." Its code follows that advice by placing both helper calls below the join test, video first and audio second.

```kotlin
check(joinResult.isSuccess) { "Join failed" }

videoHelper.startVideo()
audioHelper.startAudio()
```

Code that calls either helper ahead of the join check departs from the pattern.

**4. Find the permission handling.** The plugin's other note for this pattern says "Keep camera/mic permissions and denial handling explicit." A reviewer should be able to point to the place where the app deals with camera and microphone permissions, and also to the place where it handles a denial. The example function has no permission code of its own, so copying it does not cover this item.